**Planned replacement of the Agent Proxy key**

A planned key replacement on Claude Code's self-hosted Agent Proxy follows a fixed order. The new Agent Proxy key goes in place first. Next you run `claude self-hosted-agent-proxy doctor` and confirm that its `API:` line passes. Only after both of those steps do you revoke the old key. This order applies to routine replacements only. When the key may have leaked, use the leaked-key response, which reverses the sequence and revokes the key before anything else.